The **Your own CA** certificate option for an MCP tunnel in Claude Enterprise places two requirements of its own on the certificate authority (CA). First, the key is ECDSA only and has no passphrase. Second, more than 90 days of validity must remain. These come on top of the CA requirements that name no option, such as a SHA-256 or stronger signature and a private, self-signed root.